Reverting is the prescribed outcome for any Claude API cost lever that lowers spend while also lowering accuracy. A lever here is one change aimed at cost, such as a lower effort setting or a cheaper model. Spend is measured per completed task, and a failed task still bills its tokens and then the retry, so a saving bought with wrong answers does not count as an optimization. The reason for the revert is written down along with it.